Nadia, a site reliability engineer, set up several repeating tasks in Claude Code to watch deployments and poll logs. Her token use climbed, and she could not tell which repeating task was responsible, so she started switching them off one at a time.

The `/usage` command answers this directly. Claude Code 2.1.243 (August 25, 2026) added a Loops breakdown to it, covering tasks started with `/loop`. For each loop it shows the run count, total tokens, tokens per run and last run, so that runaway or chatty loops are easy to spot. Nadia types `/usage` and compares the rows: a high run count points to a loop that fires often, and a high tokens-per-run figure points to one that consumes a lot each time.